Seeing a 503 with the body `{"status": "shutting down"}` means the sample Python webhook handler for self-hosted Claude Managed Agents workers (beta) was canceled while waiting on its work. A 401 with `{"error": "signature verification failed"}` points to a bad signature. A 200 needs its body read: `{"status": "ok"}` reports that the queued work is done, whereas `{"status": "ignored"}` comes from this type check:

```python
if event.data.type != "session.status_run_started":
    return {"status": "ignored"}, 200
```

All four replies are produced by the sample's `handle()` function.